Upgrading from free Claude to the Pro plan does not require a new account. Log in to your free Claude account, click your initials or name in the lower left corner, choose "Settings", and go to Settings > Billing. Click "Upgrade plan", then "Get Pro plan" on the upgrade page, choose monthly or annual billing, enter payment information, and click "Subscribe". These are the same steps a new user follows after creating an account.